**Q: Writing error handling for marketplace repo validation. Any endpoint-specific error code to catch?**

There is one. On top of the general HTTP errors that any method can return, the Validate Plugin Marketplace Repository endpoint (`POST /v1/organizations/plugin_marketplaces/validate_repository`) can respond with HTTP status 403 and the code `sandbox_egress_restricted`. You find that code in the response body at `error.details.error_code`, so read that field when a 403 arrives.

Handle this separately from a missing or private repository, which is returned as a report with `valid: false`. The endpoint sits in the Plugins API, available only to Claude Enterprise organizations and not to those with HIPAA readiness enabled.